After lunch, a developer of a property-maintenance ticketing agent copies the viewer link still sitting in her terminal into a second browser window, next to the tab she opened earlier. The second window doesn't show the session.

That link came from `ant beta:sessions connect --web` (`ant` CLI 1.32.0 or later), which serves the Claude Console's viewer for a Claude Managed Agents session locally. Its URL can be opened once, and only within 2 minutes of being printed. Hers was both already used and too old. The original tab is unaffected: reloading it works.

Opening the viewer anywhere other than that tab takes a fresh URL, which means running the command again. Adding `--no-browser` keeps the CLI from opening the browser itself, so she can paste the new URL into the window she prefers within 2 minutes:

```bash
ant beta:sessions connect sesn_011CZkZAtmR3yMPDzynEDxu7 --web --no-browser
```